**Side-task suggestions in Claude Desktop cloud sessions**

Side-task suggestions were added to Code cloud sessions in Claude Desktop v1.40609.0 (2026-08-27). With this feature, Claude could suggest follow-up tasks during a cloud session, and the user started a suggested task with one click. Three destinations were offered for that task: the user's own machine, the cloud, or the same session in which the suggestion appeared.